**Spotting activity from a mobile device authenticated with Apple App Attest**

When a mobile device authenticates through Apple App Attest and its action is recorded in the Claude Compliance API's activity feed, the record attributes the action to the attested device. A parser can count on two strings for that actor, `external_client_id` and `kid_hash`, while the network address in `ip_address` and the client string in `user_agent` may be missing or null. To pick these records out of a `GET /v1/compliance/activities` response, check whether the actor's `type` equals `attested_device_actor`.